Analysis of Meta Ads and Google Ads is available from Claude through a plugin designed for agencies and community managers. Seven listed tools have names starting with `ads_`, namely `ads_overview`, `ads_campaigns`, `ads_ad_groups`, `ads_ads`, `ads_search_terms`, `ads_timeseries` and `ads_compare`. These advertising tools come with Abency, a Claude marketplace plugin for managing all the brands of a marketing agency.